**`BetaManagedAgentsBedrockMemoryStore`**

`BetaManagedAgentsBedrockMemoryStore` is the object returned by the beta Retrieve a Memory Store endpoint on Amazon Bedrock, `GET /anthropic/v1/memory_stores/{memory_store_id}`. It represents a `memory_store` on Amazon Bedrock, meaning a named container for the memories of Managed Agents. In Anthropic's example 200 response, the object's `type` field has the value `"memory_store"` and its `name` is `"User Preferences"`.